With `/add-commerce-flow`, the Claude Code plugin for Claude for commerce grows an existing agent one flow at a time. Each run does three things for the chosen flow: it copies the flow's skill, wires up the tools that the skill calls, and writes the flow's first eval cases. Claude for commerce is an open-source blueprint for shopping and merchant agents on Claude. Because this command needs an agent to add to, a brand-new project begins with `/scaffold-commerce-agent` instead.